`enforcement_status` and `enforcement_actions` can't be trusted to report actions on Claude Platform on AWS. An action is a restriction or ban that Anthropic places on a user profile, the record for one end customer. On that platform, a profile may display an open action, but it may also read `unrestricted` with an empty `enforcement_actions` list while an action is in fact open.